A certificate authority (CA) added to a Claude Enterprise MCP tunnel has a trust status that doesn't depend on the token used to add it. Revoking that token leaves the CA trusted. The trust continues until an Owner revokes the CA itself. An Owner here means a person with the Owner or Primary Owner role in the organization.